**Task budget accounting in brief**

A task budget is an advisory token allowance that a developer sets for Claude through `task_budget` in `output_config`. It is in beta on the Claude API behind the `task-budgets-2026-03-13` header and works with models such as `claude-opus-5-6`. Its meter runs on what Claude sees: thinking, tool calls, tool results and text. How large the request body is has no bearing on the count, so the payload a client uploads is the wrong number to compare against the budget.

```python
output_config = {
    "task_budget": {"type": "tokens", "total": 64000},
}
```